**Q: Quick summary of the design philosophy for each model tier in math-olympiad?**

The math-olympiad skill, Anthropic's competition math plugin in anthropics/claude-plugins-official, gives each tier a short theme in `model_tier_defaults.md`. For Haiku, the theme is "Width compensates for per-sample noise," and the file adds that scaffolding, the structure the skill builds around the model, is where the leverage is. Sonnet gets a single word: "Balanced." Opus is summed up as "Depth." The file's reasoning for Opus is that each sample is strong, so the investment should go into making the adversarial pass, where verifiers attack the proof, harder. The solver counts follow these themes, with 12 parallel solvers for Haiku, 6 for Sonnet and 4 for Opus.